For Claude-assisted research to meet professional research standards, a user can confirm that each claim rests on sourced research. That link between verification and standards is the claim made in the Claude marketplace listing for Wiley Scholar Gateway. By the listing's account, the connector is what gives users the means to carry out the check on claims in Claude's responses.